**`git fetch` and `git diff` against the generator's commit in anthropic-sdk-python**

`git fetch origin <sha>` followed by `git diff <sha>` is how a contributor to anthropic-sdk-python checks whether a line is generated. Here `<sha>` is the generator's own output, taken from the `Stainless-Generated-From` commit trailer.

```sh
git fetch origin <sha>
git diff <sha> -- src/anthropic/resources/messages/messages.py
```

Lines that appear only on the contributor's side are custom code. If the line to be changed is present in the generated commit, the repository's CLAUDE.md says the fix probably belongs in the generator.